**We're about to model a whole insurance claim form as one deeply nested output schema for Claude. Anything that might bite us as it gets larger?**

Two things: limits and latency. Claude structured outputs take standard JSON Schema, but only within the platform's JSON Schema limitations and its complexity limits, so a sprawling schema should be checked against both before you commit to it.

The latency comes from compilation. The API compiles the schema in `output_config.format` before Claude runs, and for a large schema that step can add time to the request. Test with the real schema to see what it does to your response times. If you only want token numbers while designing, token counting works with structured outputs and doesn't compile the schema.